Retry logic, tool wiring and context assembly all run between the moment an input reaches an application and the moment Claude is called. Copying the app's system prompt and model string into a fresh Claude API request skips that layer, so an eval built that way leaves it untested. For this reason the claude-api skill's build-eval workflow rules out a reconstructed API call inside the eval runner.